**Q: If a trial gets paused partway through, the PI has to tell the participants too, not just the IRB. That's what the protocol template in Anthropic's clinical-trial-protocol skill says, right?**

A: Yes. Section 10.1.2 of FDA-Clinical-Protocol-Template.md, an asset of that skill in the anthropics/healthcare repository, covers any study that is prematurely terminated or temporarily suspended. In either case the Principal Investigator (PI) will promptly inform three parties: the study participants, the Institutional Review Board (IRB) and the sponsor. The PI also provides the reason or reasons for the termination or suspension. For handling people already enrolled when a study is prematurely terminated, the template refers you to Section 7, Study Intervention Discontinuation and Participant Discontinuation/Withdrawal.